**Recorded legacy responses sometimes contain session cookies. Am I right that `modernize-transform` scrubs those before saving?**

That is what it instructs. The `modernize-transform` command in the Code Modernization plugin, part of Anthropic's claude-plugins-official repository, has Claude record baseline responses from the old system when that is safe. Any token, password or session cookie that appears in one of those recorded responses counts as a secret. Claude is told to replace it with a fixed fake value before anything is saved, so the substitution comes ahead of writing the file rather than as a later cleanup. It is also told never to print the secret.